A print shop's order assistant passes engraving text to a tool, then compares it with the wording the customer approved. Since the move from Claude Sonnet 4 to Claude Sonnet 5.6, orders that look identical on screen fail the comparison. The developer also pulls arguments out of the tool call with a homemade pattern match.

Two tool input changes apply. Coming from Claude Sonnet 4, string values on Claude Sonnet 5.6 keep their trailing newlines, so `"Happy 50th\n"` no longer equals `"Happy 50th"`. Any code that needs an exact match should be checked and should decide how to treat that final newline.

Separately, tool call arguments can be escaped differently on Claude Sonnet 5.6 than on Claude Sonnet 4, Sonnet 4.5 or Haiku 4.5. A pattern written for one escaping style can misread another, so the arguments should be read with a standard JSON parser.